# Design note: moving self-hosted runners behind an Agent Proxy

**Context.** The fleet runs Claude Code cloud sessions in a self-hosted environment, a public beta feature for Team and Enterprise plans. Its runners currently send traffic through a corporate egress proxy using `--proxy-authorization-file`, and they clone over HTTPS with a git sign-in stored on the machine. The plan is to place them behind a self-hosted Agent Proxy. Three parts of the design change.

**Egress policy.** Today the runner and session containers live in a namespace with default-deny egress, where the only permitted destinations are the hosts in the network requirements table, the git host, and the internal services that sessions need. With an Agent Proxy in front, the runner egress rule takes the place of that allowed-host list. The policy stays default-deny and stays at our own network boundary in each environment, because Claude Code cannot verify or enforce it, and model-directed session code may try to reach arbitrary hosts.

**Proxy authentication.** The existing flag has to go. A runner given `--proxy-authorization-file` or `--proxy-authorization-command` together with `--agent-proxy-url`, or with that flag's environment variable, refuses to start. The runners need a direct network path to the Agent Proxy instead.

**Clone credentials.** After the move, a runner's HTTPS clone goes through the Agent Proxy and leaves the machine's git sign-in behind. The credential will be saved in a Claude Tag bundle. This step would not apply to a runner that uses Anthropic-managed git (`--use-anthropic-git-proxy`) or a `checkout` lifecycle hook, and ours use neither.

**Rollout order.** Save the credential in the bundle, open the direct path and apply the runner egress rule, then restart each runner with `--agent-proxy-url` and without the proxy-authorization flag.